Claude Opus 4.7 bills five token types, each priced per million tokens (MTok):

| Token type | Price / MTok |
| :-- | :-- |
| Input | $5 |
| Output | $25 |
| 5-minute cache write | $6.25 |
| 1-hour cache write | $10 |
| Cache read | $0.50 |

The three cache rows belong to prompt caching. Requests sent through the Batch API receive a 50% discount on input and output. These figures are specific to Claude Opus 4.7, and the cache read rate in particular differs by model.